# Exercises: matching a need to a Claude Platform feature

Progress updates are short notes that Claude writes between tool calls. On the Messages API, they are shown by setting `thinking.display` to `"updates"` with the `thinking-display-updates-2026-08-18` beta on each request. Assume that each app runs Claude Sonnet 5.5, a supported model.

**Questions**

1. A data-cleaning agent chains many tool calls, and its panel stays blank meanwhile. The owner wants one line per step and no reasoning displayed.
2. A tutoring app wants students to see how Claude reasons.
3. A chat app wants a status line for the time that Claude spends thinking.
4. A deployment agent must hand the operator a precise shell script halfway through its work.
5. The app in question 1 moves to Microsoft Foundry, and a second copy runs on Amazon Bedrock (bedrock-runtime). Is the feature offered there?

**Answers**

1. Progress updates. They suit an interface that falls quiet during long runs of tool calls, and they give a status line for each step without reasoning on screen.
2. A summary of the thinking, which is the option when the reasoning should be shown too.
3. Thinking titles.
4. A custom tool that sends a message. Exact text needed partway through, such as code, calls for that tool rather than for progress updates.
5. Yes, in beta on both. On bedrock-runtime, `thinking-display-updates-2026-08-18` goes in the `anthropic_beta` array of the request body. The beta also runs on the Claude API, Amazon Bedrock, Claude Platform on AWS, and Claude Models on Google Cloud in its Anthropic managed and Google managed forms.